The context window in a standard multi-turn Claude API conversation begins empty, at 0 tokens, and fills turn by turn. Earlier turns are preserved completely: every user message and every assistant response becomes part of the input of each later turn. Growth continues until the conversation meets the model's context window limit, and at that point the limit cuts off the output of the turn in progress.